A developer who wants Claude to generate Excel, PowerPoint or PDF files does not have to write a Skill first. Ready-made packages of instructions, code and resources already exist under identifiers such as `xlsx`, `pptx`, `pdf` and `docx`, and Anthropic builds and maintains them. In Claude Skills this pre-built category is called Anthropic-managed Skills, as opposed to the user-defined custom type.